An internal form at a ski-resort chatbot vendor collects bucket details from staff, and typos in it keep surfacing only once Terraform runs. The developer can copy into the form the same input rules that the Terraform setup file for Enterprise Frontier Safeguards (EFS) on Claude Platform enforces:

- `bucket_name`: 3 to 63 lower-case letters, digits and hyphens.
- `organization_id`: 1 to 128 lower-case letters, digits, `.`, `_` and `-`.
- `user_profile_id`: empty, or `uprof_` plus 1 to 58 letters, digits and `_`.
- `region`: the name of an AWS region, such as `us-east-1`.

Both `bucket_name` and `organization_id` must begin and finish with a letter or digit. The bucket rule appears in the file as this condition:

```hcl
condition = can(regex("^[a-z0-9][a-z0-9-]{1,61}[a-z0-9]$", var.bucket_name))
```

A name like `ski-chat-` is therefore rejected for its trailing hyphen.